**Flat teams only: no manager of managers**

A three-tier design, where a director agent hands work to team leads that hand work to specialists, can't be assembled from listed agents in Claude Managed Agents (beta). An agent delegates one level down and no further. The platform enforces this when the director is created or updated: if either of its `predefined_agents` lists, the one under `subagents` or the one under `workflows`, references another agent that has its own `multiagent` setting, the request is refused with a 400 validation error.